# Design note: ownership and updates for the Claude Science desktop app on macOS

The Claude Science desktop app has closed and Claude Science is now in Claude, with standalone access ending on December 16, 2026 (January 8, 2027 for Enterprise). This note records how the Mac version handles updates, which depends on the form the app opens in and on what the member's account may do to the installed copy.

**Two forms.** A Mac opens Claude Science in a browser tab or in its own window. The move to its own window can come with an update that a member installs from inside the app, and it happens only when that member's account owns the installed app and can replace it. For that reason, a copy installed as root by device management never switches. A switch affects the whole copy: after the owning account makes it, all accounts that open that copy see Claude Science in its own window.

**Two update paths.** The browser-tab form checks in the background and displays **Update available**, and its update connections follow the app's proxy settings. The own-window form downloads updates without being asked and installs them when the app quits. Its update connections rely on the proxy in macOS network settings and on the certificates that macOS trusts.

**Write access in the own-window form.** The background check depends on write permission. Where the member's account can't write to the app or its folder, Claude Science in its own window makes no background check. A manual route remains through **Claude Science > Check for App Updates…**, after which macOS requests an administrator's password to install the update.